**Where a self-hosted Managed Agents server keeps vault secrets**

Agents on a self-hosted Claude Managed Agents server use vault credentials, which are stored secrets for the services that the agents call. Out of the box, the secret part of each credential sits in the server's database. Adding a `secret_store` section to the server's settings file changes the destination: the secret of every new vault credential goes to your secret manager, under a name prefix that you set aside for the server, and only a reference remains in the database.

The three cloud secret managers each need a `type`, one field that locates the store, and a `prefix`.

AWS Secrets Manager is located by region:

```yaml
secret_store:
  type: aws_secrets_manager
  region: us-east-1
  prefix: cma-server/prod/
```

Google Cloud Secret Manager is located by project. The value is the project ID, and the project number is the wrong value:

```yaml
secret_store:
  type: gcp_secret_manager
  project: my-project
  prefix: cma-server-prod--
```

Azure Key Vault is located by the URL of the key vault:

```yaml
secret_store:
  type: azure_key_vault
  vault_url: https://my-vault.vault.azure.net
  prefix: cma-server-prod--
```

None of these three blocks contains a login setting. For AWS and Google Cloud, the server authenticates the same way that it does for inference. For Azure Key Vault, it uses Microsoft Entra ID, the same way that it does for Microsoft Foundry. HashiCorp Vault, the fourth supported store, differs on this point, because its block names a login method.